A bookkeeper who automates her reports has been pasting her secret key straight into each script. She would like to keep it in one file and get a clear message when it is absent.

The Claude Cookbook notebook "Claude Skills for financial applications" (October 15, 2025) shows this pattern for the Anthropic Python SDK. It loads a `.env` file from the parent directory with `load_dotenv`, reads `ANTHROPIC_API_KEY` from the environment, and raises a `ValueError` if nothing is found. Only then does it create the client.

```python
import os
from pathlib import Path
from anthropic import Anthropic
from dotenv import load_dotenv

load_dotenv(Path.cwd().parent / ".env")
API_KEY = os.getenv("ANTHROPIC_API_KEY")
if not API_KEY:
    raise ValueError("ANTHROPIC_API_KEY not found. Please configure your .env file.")
client = Anthropic(api_key=API_KEY)
```

With this setup, a missing key stops her script before any request is sent, and the error text points her to the `.env` file.